In Anthropic's customer-support plugin, found in the knowledge-work-plugins repository, the `/kb-article` skill sets an opening sentence formula: every knowledge base article starts with a sentence that restates the problem or task in plain language. The wording depends on the article type. For a how-to article the pattern is "This guide shows you how to [accomplish X]." For a troubleshooting article the pattern is "If you're seeing [symptom], this article explains how to fix it." Claude fills in the bracketed part with the task or symptom at hand.